Passing `--org` to `axt-verify` fixes the origin that the tool expects on every checkpoint (a signed statement of the log's contents) of the beta Access Transparency transparency log. A checkpoint with a different origin line is rejected. Take the UUID from the Claude Console rather than from the Compliance API responses you are verifying. For a child organization, switch to it in the account menu at the bottom of the Console sidebar and open `platform.claude.com/settings/organization`, or look in the parent organization's list of organizations.